**Should I add the advisor to `predefined_agents` like my other Managed Agents subagents? I even named an agent `anthropic.advisor` for it.**

No on both counts. In Claude Managed Agents (beta), the advisor, a model that the primary thread consults for guidance, is configured only through its own `advisor` setting in the `multiagent` block. It can't be an entry in `subagents.predefined_agents` or `workflows.predefined_agents`, the lists of existing agents available for delegation and for workflow runs.

The name you picked will also cause trouble. Enabling `advisor` reserves `anthropic.advisor`, and for as long as it stays enabled, a request whose lists include an agent with that literal name fails with a 400 validation error. Drop that agent from the list or give it a different name. Advisor models aren't offered on Amazon Bedrock.